XML tags were once a recommended way to add structure and clarity to prompts. Anthropic's article "Best practices for prompt engineering for 2026" (November 10, 2025) says modern models are better at understanding structure without them, and that for most use cases clear headings, whitespace and explicit language such as "Using the athlete information below..." work just as well with less overhead. The tags might still be helpful with extremely complex prompts that mix multiple types of content, when you need to be absolutely certain about content boundaries, or when working with older model versions.